**Pointer members of the browser use tool and the targets they accept**

The browser use tool is a client toolset for the Claude Messages API. One `browser_toolset_20260801` entry in `tools` offers Claude a set of member tools, and the executor (the application code that drives the browser) performs each call. Its pointer members differ mainly in how they say where to act. A `CoordinateTarget` is a coordinate, a `RefTarget` is a referenced element, and a `Target` may be either one.

Five click members accept the general `Target`: `left_click`, `right_click`, `middle_click`, `double_click` and `triple_click`. Each also takes an optional `modifiers` chord that is held during the click, such as `"shift"` or `"ctrl+shift"`, and an optional `tab_id` that defaults to the active tab. A triple click typically selects a line or a paragraph.

Pointer movement without a click comes in two forms. `hover` accepts any `Target`, so it can rest on an element or on a coordinate. `mouse_move` accepts a `CoordinateTarget` only.

Dragging is entirely coordinate-based. `left_click_drag` takes `from` and `target`, presses at the first, drags to the second and releases. A custom drag is assembled from `left_mouse_down`, which presses and holds the left button, and `left_mouse_up`, which releases it. Both take a `CoordinateTarget`.

Scrolling shows the split most clearly. `scroll` acts at a viewport position given as a `CoordinateTarget`, with a `scroll_direction` of `"up"`, `"down"`, `"left"` or `"right"`. Its optional `scroll_amount` counts scroll-wheel notches from 1 to 10 and defaults to 3. `scroll_to` takes a `RefTarget` and brings that element into view.